**I'm new to streaming with the Claude API. Claude called my tool, but the first event shows `input: {}`. Did it forget the arguments?**

The arguments are on their way. When a `tool_use` content block streams from the Claude Messages API, its opening `content_block_start` event carries `input: {}` purely as a placeholder. The real input follows in a series of `input_json_delta` events, and each one holds a piece of text in its `partial_json` field. Join those pieces in the order they arrive, then parse the combined string once the block closes with `content_block_stop`. Code that reads `input` from the start event sees only the empty object. This works the same way whether or not the tool has `eager_input_streaming` set.